Checking spend against limits for a whole Claude Enterprise organization takes only a few lines of Python, given an Enterprise Admin API key with the `read:spend_limits` scope:

```python
client = anthropic.Anthropic()

effective_limits = client.beta.organization.spend_limits.effective.list(limit=20)

for effective_limit in effective_limits:
    scope = effective_limit.scope
    if scope.type == "user":
        amount = effective_limit.amount or "unlimited"
        print(f"{scope.user_id}: {effective_limit.period_to_date_spend} of {amount}")
```

The SDK fetches further pages during iteration, so `limit=20` is the page size and not a total. The rows come from the Spend Limits API endpoint `GET /v1/organizations/spend_limits/effective`, reached through the SDK's `beta` namespace as `spend_limits.effective.list`.